**Locating key and service events in the Compliance API**

Renaming a scoped API key and changing its activation state both produce the same entry in the Claude Compliance API activity feed: `scoped_api_key_updated`. Deleting the key produces `scoped_api_key_deleted`. For organization services, explicit creation is named `service_created` and deletion is named `service_deleted`. Their keys are tracked with another pair, `service_key_created` for a new service key and `service_key_revoked` for a revocation. Request the feed with `GET /v1/compliance/activities` and filter by any of these names.

```
GET /v1/compliance/activities?activity_types[]=service_key_created&activity_types[]=service_key_revoked
```